An operations director at a freight company has three complaints on her desk. Two internal systems don't share information, a regional manager wants charts without waiting for an analyst, and the engineers want one place to bring in, process and model data.

The Data and analytics category of Anthropic's "Powered by Claude" directory, a curated list of businesses that use Claude, has an entry for each:

- Interop.io provides an enterprise integration platform that enables data flow and interoperability between different applications and systems.
- Julius AI is an AI Data Analyst that lets anyone analyze data, get insights and create visualizations, which suits the regional manager.
- Snowflake covers the end-to-end data lifecycle, from ingesting and processing data, through analyzing and modeling it, to building and sharing data and AI applications.